Plotting figures gathered from fetched pages takes two capabilities in a Claude API request: web access, and a sandbox for the application's own visualization work. The same holds for data analysis and file processing. With web search or web fetch versions dated `_20260209` or later, the version of the code execution tool matters, because an older one causes the API to reject the combination. The accepted versions are `code_execution_20260120` and later.

```json
{
  "tools": [
    { "type": "web_fetch_20260318", "name": "web_fetch" },
    { "type": "code_execution_20260120", "name": "code_execution" }
  ]
}
```